Each time Marcus, a security analyst, wants a quick look at recent activity in his agency's Claude for Government organization, he first works out a start date a month back and pastes it into his request. That step is no longer needed.

Release 2026.11.19.1 of Claude for Government changed the Compliance API, which returns activity events, so that a request no longer needs a lower time bound, meaning an earliest time for the events. A request that leaves the bound out covers the 30 days that the API serves.

Marcus can drop the date calculation and send the request with no start time. Leaving the bound out doesn't reach further into the past: the result spans those 30 days and nothing earlier.